Rafael, a site reliability engineer, has picked the points for the rollout part of his RFC. Under that heading the document still says "[To be written]", and he wants to know how real text gets there and what he does next.

The Drafting step of the doc-coauthoring skill, Anthropic's set of co-writing instructions for Claude in the anthropics/skills GitHub repository, spells it out. Claude announces that it will draft from what the user selected and uses `str_replace` to replace that section's placeholder text with the drafted content.

What follows depends on where the document lives. If it is an artifact, Claude provides the link. If it is a file, Claude confirms completion and names the file. In both cases the skill tells Claude to ask the user to read the draft and indicate what to change, noting that being specific helps learning for the next sections.